**`toolPolicy` in `managedMcpServers`**

`toolPolicy` is a field that each `managedMcpServers` entry can carry in the managed configuration of Claude Desktop on 3P (third-party deployments). It sets the approval state of the server's tools one by one, identifying each tool by its name as the server lists it. The accepted values are `"allow"`, `"ask"` and `"blocked"`. In this fragment the tool names are placeholders:

```json
"toolPolicy": {
  "first_tool": "allow",
  "second_tool": "ask",
  "third_tool": "blocked"
}
```